An operations engineer at a game studio keeps a hand-edited spreadsheet of every key and token the team has cancelled for Claude Code. It is always out of date, and he worries that an automated log would expose the secrets themselves.

He can replace the spreadsheet with the Claude Compliance API, whose activity feed records each revocation as a `claude_code_credential_revoked` activity (the `ClaudeCodeCredentialRevoked` object). It covers four kinds of Claude Code credential: runner pool keys, agent proxy keys, runner tokens and session tokens. The activity states that a revocation happened, but the credential itself is never recorded in it.

```
GET /v1/compliance/activities?activity_types[]=claude_code_credential_revoked
```

The results are paginated. A page can hold fewer than `limit` activities while `has_more` is `true`, so his script should keep paging until `has_more` is `false`.